**Curious about the internals: when Claude compacts a conversation, does it look at earlier thinking or just the visible messages? And is that call exempt from the usual safety checks?**

Earlier thinking is included. In on-demand compaction, a beta Claude API feature enabled with the `compact-2026-09-04` header, the summarizer (the call that writes the summary) reads the entire conversation. That holds whether you rely on the default prompt or pass your own `instructions` in the `compaction` parameter. Custom instructions change the prompt, and the input stays the whole conversation.

There is no exemption. The summarization call is covered by the same safeguards as any other request, so it can be declined. In that case `stop_reason` is `"refusal"` and no summary comes back.